Data that a customer shares while using Anthropic's commercial products is kept out of the training of Anthropic's models. This holds for Claude for Work accounts on the Team and Enterprise plans and for the Anthropic API. One condition lifts it, and it depends on the customer's own decision: choosing to take part in Anthropic's Development Partner Program. A commercial customer that has not chosen to participate stays under the no-training default.